A Specification Enhancement Proposal (SEP) is the required form for any proposed change to the Model Context Protocol (MCP) specification. SEPs are the project's primary mechanism for three things: proposing major new features, collecting community input, and documenting design decisions. The complete SEP process, along with the format requirements and the status workflow, is described in MCP's SEP Guidelines.